**Decision guide: `list` or `stream` for Claude Managed Agents session events**

A session in Claude Managed Agents produces events, such as `user.message` and `agent.message`. The `ant` CLI offers two ways to view them, and the choice depends on timing.

Suppose you have just sent a message, identifying the session with `--session-id`:

```bash
ant beta:sessions:events send \
  --session-id session_01JZCh78XvmxJjiXVy3oSi7K \
  --event '{type: user.message, content: [{type: text, text: "Summarize the benefits of type safety in one sentence."}]}'
```

**Choose `stream` to follow work in progress.** With `--format jsonl`, every event is written to stdout at the moment it arrives:

```bash
ant beta:sessions:events stream \
  --session-id session_01JZCh78XvmxJjiXVy3oSi7K --format jsonl
```

**Choose `list` when the reply is already in and you want a readable transcript.**

```bash
ant beta:sessions:events list \
  --session-id session_01JZCh78XvmxJjiXVy3oSi7K \
  --type user.message --type agent.message \
  --transform 'content.0.text' --raw-output --format auto
```

Repeat `--type` for each event type you want listed. The path `content.0.text` extracts the text from the first block of each message, which `--raw-output` then prints unquoted.

**Choose whether you want the explorer.** In a terminal, the default behavior of list commands is to open an interactive explorer. Adding `--format auto`, as the transcript command does, overrides it so that the text is printed.